One shared config file drives two screen-control bots at a bicycle distributor. One bot runs on Claude Opus 5.5 and the other on Claude Opus 4.6, both through the Claude API, and the Opus 5.5 bot fails with a 400 error.

The config declares `computer_20251124`, an earlier version of the computer use tool, which gives Claude screenshot, mouse and keyboard control. The usable version depends on the model. Some models, such as Claude Opus 5.5 on the Claude API, accept only the `computer_toolset_20260801` toolset and return a 400 error for earlier versions. Claude Opus 4.7, Claude Opus 4.6, Claude Sonnet 4.6 and Claude Opus 4.5 support computer use only through `computer_20251124`, which requires a beta header.

No single setting covers both bots. The Opus 5.5 bot needs `{"type": "computer_toolset_20260801"}`, with no beta header, while the Opus 4.6 bot keeps `computer_20251124` and its beta header.